**`requireCoworkFullVmSandbox` and the Claude Enterprise migration**

`requireCoworkFullVmSandbox` set to `true` in the policy or profile that carries the Claude settings is ignored by Claude Desktop on a cloud provider, but Claude Enterprise applies it. Tasks then run only in the VM sandbox, and the migration waits until the key is removed. Remove it as part of the configuration change and keep it removed afterward, because setting it again leaves users unable to continue their migrated tasks. An organization that needs tasks to run only in the VM sandbox in Claude Enterprise should ask its Anthropic account team before migrating.